After a teammate improved the grading agent in a language-learning app, the tutor agent kept calling the old one. The developer had assumed that leaving out a version number meant "always the newest".

In Claude Managed Agents (beta), a `predefined_agents` entry references an already created agent that the lead agent or its workflows can use. An entry such as `{"type": "agent", "id": agent.id}` has no `version`, so it is pinned to whichever version is latest when the listing agent is created, or when an update sends the list. A bare ID string is shorthand for the same entry and behaves identically. To choose an exact version, write `{"type": "agent", "id": agent.id, "version": agent.version}`.

To pick up the improved grader, he updates the tutor and sends the list again. These lists belong to the `multiagent_20261001` type of the `multiagent` block, which Amazon Bedrock lacks.